Skills and plugins in Claude for M365 add information to chat requests. Every request includes the name and description of each skill that is turned on, and when Claude uses a skill, the add-in also sends its instructions and Markdown files. With a Claude account sign-in, a request also includes the name and description of each plugin the user has turned on, with the names of its skills and connectors. Under that sign-in, the organization's Claude settings can turn skills off, which stops both the skill and the plugin descriptions.